**`web_search`: gate it behind approval or let it run?**

Decide by what the agent handles. In Claude Managed Agents (beta), set `always_ask` on `web_search` if the agent works with data you would not want sent in a search query, so each call waits for your approval. Otherwise, `always_allow` is the recommended policy.

An allowlist does not settle the question. `allowed_domains` on `web_search` controls which sites the results come from. It does nothing about what the query contains, and it does not stop the query from reaching the search provider. The strict setting, as a Python entry in the agent toolset's `configs`:

```python
{"name": "web_search", "enabled": True, "permission_policy": {"type": "always_ask"}}
```